**Q: Is it true that the line chart pattern in Anthropic's build-dashboard skill treats the y values as money? And what else does it preset?**

True. The Chart.js line chart in the build-dashboard skill (data plugin, knowledge-work-plugins repository) formats both tooltip labels and y-axis ticks as currency, through callbacks that call the skill's `formatValue` helper:

```javascript
y: {
    beginAtZero: true,
    ticks: {
        callback: function(value) {
            return formatValue(value, 'currency');
        }
    }
}
```

The tooltip callback likewise calls `formatValue(context.parsed.y, 'currency')` after the dataset's label. As for the other presets, the chart sets `interaction: { mode: 'index', intersect: false }`, places the legend at the top with `usePointStyle: true` and `padding: 20`, hides the x-axis grid with `grid: { display: false }`, and starts the y-axis at zero with `beginAtZero: true`.